**When Claude for iOS and Claude for Android get blocked**

Two options of the "Mobile app restriction" setting, "Block unmanaged apps" and "Block all mobile apps", block Claude for iOS, Claude for Android, and the other Claude mobile apps apart from Claude for Intune. The third option, "No restriction", does not block them. In the activity feed of Anthropic's Compliance API, `GET /v1/compliance/activities`, the two blocking options produce a `current_value` of false, while "No restriction" corresponds to true or null. This change is listed in a `ClaudeOrganizationSettingsUpdated` activity under the update type `public_mobile_apps_enabled`.